# Code review: an integration checklist for workflow runs

A pull request adds dynamic workflows, the Claude Managed Agents feature that lets an agent write workflows and start workflow runs, to a service on the Claude API. A workflow is a program that runs many agents and combines their output. The author attached this checklist:

```text
Beta header:      none needed
Feature status:   beta on some models, depends on model choice
Endpoints used:   /v1/agents, /v1/sessions, /v1/environments
Transcripts:      no cleanup planned, assumed temporary
```

**Comment on the beta header.** This line is wrong. Dynamic workflows and workflow runs require `managed-agents-2026-04-01`. A beta header is how Claude Platform grants access to an experimental feature or a new model capability that is not yet part of the standard API, so the service has to send this one.

**Comment on feature status.** The model makes no difference here. Dynamic workflows are in beta on every model, so please drop the suggestion that switching models changes the status.

**Comment on transcripts.** Sessions in Managed Agents are stateful, and a transcript persists until you delete it. If the service should not keep old transcripts, deletion has to be a step that we own.

**Comment on endpoints.** The list is fine, and these same three paths are the ones covered by the Managed Agents data handling status: not eligible for HIPAA, and not eligible for zero data retention (ZDR) apart from self-hosted Managed Agents under Legacy ZDR. A short note would help later readers.

The corrected checklist:

```text
Beta header:      managed-agents-2026-04-01 (required)
Feature status:   beta on every model
Endpoints used:   /v1/agents, /v1/sessions, /v1/environments
Transcripts:      persist until we delete them
```